**Claude Tag's identity model: shared and personal surfaces**

Claude Tag's identity model divides Slack into two surfaces. Channels and group direct messages (DMs) are shared, and Claude acts in them through its own service accounts. One-to-one DMs are personal. Two exceptions cross that line. First, when a member's own connectors serve their request in a channel or group DM, that work runs with the member's permissions and under their name. Second, a one-to-one DM from someone who hasn't connected a Claude account runs as Claude Tag. The product is available on Team and Enterprise plans.